**Q: How are screen positions written for Claude's computer actions, and do I always get one?**

In the Claude Messages API computer toolset, actions such as `scroll` and `mouse_move` take a `coordinate` field: an array of exactly two numbers (`minItems: 2`, `maxItems: 2`). The first number, x, counts pixels from the left edge, and the second, y, counts pixels from the top edge.

```json
{ "coordinate": [120, 480] }
```

That value points 120 pixels in from the left and 480 pixels down from the top.

Whether the field is present depends on the action. For `scroll` it is optional and may be null, and omitting it means the current cursor position is used. For `mouse_move` it is not marked optional.